A media company on the Claude Enterprise plan lets its producers load workflows built by outside authors. Samuel, the administrator, wants those uploads checked for harmful content, and his company has built its own set of roles for different teams.

He needs **Skill and plugin security scanning**, under which Claude checks each third-party skill and plugin that users upload or edit for malicious content before it can run. To turn it on:

1. Go to **Organization settings > Plugins & skills** and select the "Policy" tab.
2. Turn on **Skill and plugin security scanning**.

Because the company uses custom roles, Samuel can further define who scanning applies to. He turns on the **Skill and plugin security scanning** capability for the roles that should have access to it. Organizations using customer-managed encryption keys (CMEK), zero data retention (ZDR), or HIPAA configurations can't use scanning.